**When default materiality tiers are used**

A user who has never set custom materiality thresholds still gets a filtered regulatory digest. The items are classified with the default tiers, and an appended note discloses that the defaults were applied. That note also points to two ways of tuning the thresholds: rerunning setup with `/regulatory-legal:cold-start-interview --redo`, or editing `~/.claude/plugins/config/claude-for-legal/regulatory-legal/CLAUDE.md` by hand. Claude receives this fallback rule from `reg-feed-watcher`, the skill that checks regulatory feeds in the regulatory-legal plugin of Anthropic's claude-for-legal repository.